**I've clicked all over the Claude Tag settings page and can't find a budget field. Where do I cap spending?**

Spend limits for Claude Tag are on the Usage page, not the Claude Tag settings page, which is easy to miss. The Usage page holds three things:

- The organization-wide limit for the month
- The default limit, which applies to Slack channels without their own
- One row per channel, showing its spend against its own limit or the default

If you set a channel's limit to none, its row shows "No spend limit" and has no usage bar. That channel still isn't uncapped, because the organization-wide limit continues to apply to it as the only limit.